A lock set on the tenant Config page in Claude for Government reaches everyone in the tenant. A lock is the control, applied with **Must use this value**, that prevents lower levels from changing a setting. Placed at the tenant, it makes the setting read-only for every organization and at both group levels, which are tenant-wide group settings and organization group settings.